After a reorganization, an operations manager at a utility company needs the groups of agents in Zoom Contact Center to match the new org chart. Her script must first see who reports where and then make the changes.

Two classic OAuth scopes, or named app permissions, divide this work, as listed in the Zoom plugin for Claude's classic scopes reference. `contact_center_team:read:admin` is associated with getting a team and with listing teams, a team's parent teams, its child teams, its supervisors and its agents. `contact_center_team:write:admin` is associated with creating, updating, moving and deleting a team. It also covers assigning and unassigning team supervisors and team agents.

The script uses the read scope to map the current structure. It uses the write scope for calls such as Move a team and Assign team agents, so the manager requests both.